**Finding out whether a Slack channel can reach Jira or Google Drive**

Before expecting Claude Tag to file a ticket in Jira or read a doc in Google Drive, confirm that the Slack channel has the matching connection to that app. Adding a missing one is a job for an admin. The quickest way to see what is already in place is to ask Claude directly in that channel with the message `@Claude what can you access from this channel?`